# Troubleshooting: a pushed change isn't reaching Claude Code plugin users

**Symptom.** You maintain a Claude Code plugin marketplace (a `marketplace.json` catalog), you pushed a change, and users still see the old behavior after updating.

**Cause 1: the version string stayed the same.** If the plugin sets `"version": "1.0.0"` and you push commits without editing that value, users remain on their cached copy. Either raise `version` on every release or omit it. This rule covers all installs other than in-place loads and installs from a `command` source.

**Cause 2: a channel branch moved without a version change.** If you run stable and early-access marketplaces that point at different refs (branches or tags) of one plugin, remember that Claude Code detects updates by comparing versions. A ref that advances under an unchanged version leaves users on the cached copy. Give the two refs different `plugin.json` versions, or drop `version` so the commit SHA tells them apart.

**Cause 3: you edited a `command` source.** After you change its `command` or switch its `mode`, Claude Code runs the new command only once the user installs or updates the plugin again. When the user's copy of the marketplace picks up your edit, the once-per-session background run of the command stops for them, so new output from the tool doesn't arrive. Ask the user to open the Errors tab in `/plugin`, where an entry shows the new command and the `claude plugin update` command to run. They run that in a terminal, and Claude Code displays the new command and asks them to accept it.

**What to rule out.** The version string isn't the cause for a plugin loaded in place from a marketplace added from a local path. That plugin loads your current files at every session start, whatever `version` says.